# Test checklist: trying a Claude Code mod outside the terminal

A Claude Code mod that draws interface elements or plays sound can look broken in the VS Code extension or the Desktop app for reasons that lie in the test setup. Confirm these conditions before changing code.

**In the VS Code extension**

- [ ] Open the Extensions view and read the Claude Code extension's version. Mod drawings appear in the chat panel only from 2.1.299 onward, and an older extension can be updated in that view.
- [ ] Note where the session runs. Amazon Bedrock, Google Cloud's Agent Platform, Microsoft Foundry and Claude apps gateway sessions don't fetch feature flags, and in such sessions an extension below 2.1.304 draws nothing for mods. Update it, or test by running `claude` in the integrated terminal.

**In a cloud session in the Desktop app's Code tab, for `$.audio.play`**

- [ ] Trigger a clip and watch the session's title bar. The speaker button shows up once the app receives a clip.
- [ ] If the speaker is crossed out, sound is off. Select it, then trigger the clip a second time to hear it.
- [ ] Keep the app window focused at the moment the clip starts. A non-looping clip that begins while the window lacks focus is skipped, so click in the window and retrigger.
- [ ] Clear any waiting permission prompt or question. A non-looping clip that begins while one is pending is skipped too, so respond first and retrigger.

A clip that loops is exempt from the last two conditions.